**SEP-1699 is marked Final, so I can treat its text as the definitive rules for my MCP server, right?**

No. Final status means that SEP-1699, the Model Context Protocol (MCP) proposal "Support SSE polling via server-side disconnect" created on 2025-10-22, is preserved as a historical record of the design as it was accepted. Changes made to the protocol after finalization do not appear in it.

For authoritative requirements, use the current MCP specification together with its changelog. SEP-1699 remains useful for understanding why server-side disconnects on the Streamable HTTP transport were proposed and how they were designed, but if its wording and the current specification differ, build your server to the specification.